# The 4D framework in Claude Academy's AI Fluency courses: questions and answers

**What do the four Ds stand for?**
The 4D AI Fluency framework has four parts: delegation, description, discernment, and diligence.

**Which courses in the Claude for higher education collection apply it?**
Two Claude Academy courses, AI Fluency for educators and AI Fluency for students, apply the framework, each to a different setting.

**How does the educators' course use the framework?**
AI Fluency for educators turns it toward the work of teaching. Faculty, instructional designers, and education leaders learn to apply the 4D framework when they design courses, prepare learning materials, and teach.

**How does the students' course use it?**
AI Fluency for students takes the same four parts and applies them to student life.

**Is the educators' course only for people who teach classes?**
No. Instructional designers and education leaders are part of its audience alongside faculty.

**How much time does AI Fluency for educators require?**
About an hour and a half. The course consists of 4 lessons and 1 quiz.

**A department head wants instructors and students to share a vocabulary for working with AI. Do these courses support that?**
Both rest on the same framework, so instructors who take AI Fluency for educators and students who take AI Fluency for students each work with delegation, description, discernment, and diligence.